Someone drawing a network diagram of a Claude Enterprise MCP tunnel should label two segments separately. The segment from Anthropic to the proxy (`mcp-proxy`) is encrypted with TLS on every request. The segment from the proxy to the Model Context Protocol (MCP) server is outside that protection. To see whether it travels in the clear, look at the internal URL that the server's route points to: no encryption is applied on that hop for an `http://` route.